**New instructions without touching the top of the prompt**

In a cooking companion app, users often announce halfway through that they have switched to metric units. The app also wants to tell Claude, for one reply only, that a kitchen timer just went off. Today it edits the system prompt for both, which alters the cached prefix.

Claude Platform has a fit for each. A mid-conversation system message adds a system instruction partway through the conversation, leaving the top-level system prompt and the cached prefix before it unchanged. That suits the metric switch. A turn-scoped system message is the short-lived variant: it applies only until the next user message. After that it remains in the history but renders nothing and costs no input tokens. That suits the timer notice, which the app can leave in place without paying input tokens for it on later turns.